The packing-list skill belongs to the Order Management for Etsy plugin in the Claude marketplace. From a seller's Etsy orders it makes either a packing list or a production list, grouped by order or by product. The list includes options, quantities and exact personalization. Requests for a pick list or for packing slip text are among the cases it is meant for.